Someone without coding skills or technical training can still put a private market question to Crunchbase's data from an AI tool, by asking it in plain English through Crunchbase MCP in the Claude marketplace. Choosing the filters, fields and connections is work that Crunchbase says it does itself, including ones the user might not have thought to ask for, and the reply is described as a complete answer with sources. By Crunchbase's own claim, raw search and list data is all that most other MCP servers provide.